A specific recovery play is the end point of a right answer for Pelledryn Data Sciences in the Agent SDK workshop's account-intelligence breakout from Anthropic. To reach it, the agent has to weigh a leading indicator (the executive sponsor is leaving) against a lagging one (usage is strong). That comparison depends on cross-referencing the churn-signals playbook, which in turn follows from spotting the departure note while reading interaction history. Taken from history to recommendation, this sequence is the correct reasoning chain for account A-2201.